**Comparison: running `ant apply .` from `webhook-demo/` or from its parent**

In the anthropics/claude-quickstarts repository, `managed-agents/self-hosted-sandboxes/webhook-demo/` declares a demo agent and a self-hosted environment. Its README says to run the `ant` CLI's `ant apply .` from that directory and warns against running it from the parent, `self-hosted-sandboxes/`. Two behaviors of the command explain the difference. It walks the directory it is given, and it finds a `claude-lock.json` lockfile, the file that records resource IDs, in any directory above the one it runs from.

**From `webhook-demo/`, the intended place**

- The command shows a plan and creates two resources once you approve.
- One is the demo agent. The other is the environment in `environments/webhook-demo.yaml`, a work queue drained by the provider you deploy.
- The IDs of both are recorded in `claude-lock.json`.

**From `self-hosted-sandboxes/`, the place to avoid**

- The walk reaches other demos as well, so the command would also create the agents and environments declared by `docker/`, `docker-memory/`, `archil/` and `openshell/`.
- `claude-lock.json` would be left in the parent directory.
- Since `ant apply` picks up a lockfile from any directory above it, each demo underneath would then record its IDs in that parent file. A demo's own `start.sh` does not look there.